**The `source` field of a plugin marketplace**

`source` is a field on each plugin marketplace returned by the Claude API's List Plugin Marketplaces endpoint (`GET /v1/organizations/plugin_marketplaces`, Claude Enterprise only). It states where the marketplace's Plugins come from. With `manual`, they are uploaded. With `github`, `gitlab` or `public_git`, they are synchronized from the Git repository that the owner connected. A marketplace with one of those three repository values does not take uploads at all.